**Q: I'm looking through the Picking the Right Model workshop files and there's both a `sweep.md` and a `tau2-bench.md`. Does the tau2-bench one replace the general sweep method?**

No, it supplements it. Both files sit in the `references/` folder of the eval-audit-and-sweep skill, a Claude Code skill from the Picking the Right Model workshop at the Code with Claude conference, published in the GitHub repository anthropics/cwc-workshops. `sweep.md` holds the generic guidance for a sweep, which means running an eval across models and inference parameters such as extended thinking and effort. `references/tau2-bench.md` is read alongside it when the eval under test is Sierra's `tau2-bench`. It turns the generic guidance into concrete steps for that harness and for the workshop demo, and none of it changes the general method.